**Q: What's on the financial diligence list in dd-checklist?**

Seven items make up Financial Due Diligence in `dd-checklist`, the due diligence skill in the private-equity plugin of Anthropic's anthropics/financial-services repository:

- Quality of earnings (QoE), meaning revenue and EBITDA adjustments
- Working capital analysis, comparing normalized with actual
- Debt and debt-like items
- Capital expenditure, split into maintenance and growth
- Tax structure and exposure
- Audit history and accounting policies
- Pro forma adjustments (run-rate, synergies)

In the skill's sample tracking table, a QoE report appears under the Financial workstream with priority P0.